How hard a problem a model can reliably carry, along with the price and speed cost of that capability, is what mainly separates one Anthropic model class from another. Subject matter is not the dividing line: a finance team and a science team are not steered toward different classes. Anthropic stated on July 24, 2026 that coding, agentic tasks and knowledge work are among the areas that all models are trained to excel in across the Claude family.